Every poll in a Java service for auction houses pulls the full review list and discards most of it. The developer would rather ask for one auction house's items only.

The company offers Enterprise Frontier Safeguards (EFS), holds this customer's bucket, and polls for Safety Cases to review. The poll accepts a query parameter for this purpose: `user_profile_id`, set to the customer's user profile ID. In Java it is `userProfileId` (PHP: `userProfileID`; C# and Go: `UserProfileID`).

The existing code is worth keeping as a check, because the filter can miss a Safety Case. To verify, list without the parameter and match the ID against `transcripts[].user_profile_id`. Java spells that `transcripts[].userProfileId`, PHP `transcripts[].userProfileID`, and C# and Go `Transcripts[].UserProfileID`.